# Troubleshooting: "A classifier had no result"

**Applies to:** Claude Approvals, in public beta for Team and Enterprise organizations.

**Symptom.** The **Claude Approvals** check on a pull request fails with the title **A classifier had no result**.

**Cause.** A classifier answers a question about the change, and a rule in `.claude/approvals.yml` reads that answer in a condition such as `"repo/change_risk = low"`. The check fails this way when the rule's own `if` needs the answer and the run didn't produce one. The same gap inside an override is handled differently: the override leaves the rule's own `verdict` in place.

**Find out why the run gave no answer.** A condition normally reads one of two values:

| Value | What happened |
| :- | :- |
| `incomplete` | The run ended by itself without a usable answer, for example at its time or cost limit |
| `error` | The run failed to start, was broken off, or took longer than the check waits |

Check your organization's compute requirement too. A custom (`repo/`) classifier runs as a Claude Code cloud session on Anthropic's infrastructure, so where self-hosted compute is required, the condition reads `error` in place of the answer.

**Fix.**

1. Take the comparison that reads the classifier out of the rule's `if` and put it in an override. Adding an override alone doesn't help, since an override can't choose another verdict for an answer missing from the rule's own `if`.
2. If you want a different verdict from the rule's own when the answer is missing, add an override on `= error` or `= incomplete`.
3. Place that override above the overrides that read the answer.